Less thinking, less tool calling and less self-checking usually add up to a smaller bill per task and often a shorter wait. On the Claude API, all three behaviors are governed by one control, the effort parameter. Turning it down is a tradeoff and not a free saving, because some accuracy can be given up. No fixed figure describes that loss: it shifts with the kind of task and with the Claude model in use.